**Meeting minutes: choosing a model for the ticket-summary feature (Claude API)**

**Item 1. The results slide.** Lena presented pass rates for two variants, each calling a different model. Arun objected that the decision concerns how much quality the team gets for what cost and latency, and that pass rate seldom answers this alone. *Agreed:* the slide will show cost and latency next to quality for both variants. Absolute numbers come first, so the quality-vs-cost and quality-vs-latency trade-offs can be read directly.

**Item 2. Whether the numbers can be trusted.** Arun asked for a metrics hygiene pass, meaning a check that each token, cost and latency figure describes the model under test and not the eval rig around it. Two findings followed.

- The cheaper-looking variant ran second and shows a much higher cache-read share. It had a warm prompt cache while the other ran cold, so some of its cost and latency advantage reflects run order. The comparison is flagged.
- The runner counts retries as latency. The variant that met more transient errors therefore looks slower than it is.

**Item 3. Cost column.** The runner multiplies all tokens by one assumed rate and adds in the spending of the LLM judge (the model that scores outputs). *Agreed:* each row is priced from its recorded tokens at the rates of the model it actually used, cache rates included. The price of a cache read differs by model. Judge spending moves to `judge_model` and `judge_usage`, since blending it in can hide or dampen the difference between variants.

**Actions.** Lena reworks the cost and latency columns. The model choice is postponed until the revised slide exists.